Provisioning a host for agent sandboxes, Wei wonders whether the working files can share the root disk. The README of the openshell-policy reference in `anthropics/claude-quickstarts` advises otherwise: keep `state/` on a volume of its own and watch it.

A full disk breaks most of agentpolicy, the tool that holds Claude Managed Agents sandboxes on NVIDIA OpenShell to their network limits. `agentpolicy stop` still halts what is running and says the stop is not recorded, while everything else that writes the ledger fails.

Two things keep filling that space. Allowed requests are logged without a cap. Also, each connection to a host that no rule names adds a `gateway_draft` line to the ledger, the reviewer's rejection of a draft rule OpenShell files by itself. Those lines do not count toward the breaker that stops a session after repeated rejections, so the breaker will not limit them.